After a Claude Code upgrade, administrator Hamid gets a surprising message: a retired analytics MCP server has appeared in a developer's session. It was still listed in the company's `managed-mcp.json`, but Hamid had kept it hidden simply by leaving it off the allowlist.

That approach stopped working in Claude Code 2.1.259, released on September 2, 2026. The release changed `allowedMcpServers` to govern only the MCP servers that users add themselves. As a result, a literal `managed-mcp.json` server that the allowlist used to filter out loads on upgrade.

To keep the analytics server off, Hamid adds it to `deniedMcpServers`. Administrators who have not yet moved to 2.1.259 can compare `managed-mcp.json` with `allowedMcpServers` beforehand and deny any server that only the allowlist was holding back.